A self-hosted Claude Managed Agents deployment can decline to save an agent that names the MCP server for as long as the operator has not set up their server. That sets the order of work in a Keycloak realm accepting the deployment's grants. Agents that already exist come first, with the operator supplying each one's ID and scopes. Once the operator's server setup is done, each new agent gets its Keycloak user through the same steps.